**Q: Am I right that the figure markup in a k12-check-for-understanding check has to be in the teacher guide too, not only on the student copy?**

Yes, it applies to both. The checklist in Anthropic's `k12-check-for-understanding` skill requires every figure to carry `<title>` and `<desc>` with `role="img"` and `aria-labelledby`, in both files: the student file and the teacher guide. The same checklist entry adds a consistency requirement. Item text and choice order must be identical between the two files, so a question reads the same way and lists its answer choices in the same sequence in each.